**Q: Someone deleted an old API key during cleanup and one service began failing with 401. Another service had no key at all, yet its logs show no 401. Why the difference?**

The first service still sent a credential. A revoked or deleted key makes the Claude API answer 401 `authentication_error`, as does a key in an invalid format or a request that arrives with no `x-api-key` or `Authorization` header.

If the second service uses the Python or TypeScript SDK, its request never went out. With no credential configured at all, those SDKs fail before sending, so no 401 exists to catch or log. Error handling that looks only for a 401 will miss that case. For both services, set `ANTHROPIC_API_KEY` to a valid key, or run `ant auth login` and leave the client constructor empty.